**Where Claude's reasoning feature is available**

Teams that reach Claude through Microsoft Foundry, Claude Platform on AWS, Amazon Bedrock (bedrock-runtime included), either the Anthropic managed or Google managed version of Claude Models on Google Cloud, or the Claude API directly can all let Claude work through a problem before replying. The feature is thinking, and every one of those platforms offers it as stable. For zero data retention (ZDR), it counts as eligible, subject to restrictions on Covered Models.